**Q: I finally have a Zoom access token. Before I write more code, what's a fast way to see whether it works?**

Run the two quick probes from the REST API preflight runbook in the partner-built Zoom plugin, part of Anthropic's knowledge-work-plugins repository. Both send the token as a bearer token:

```bash
curl -X GET "https://api.zoom.us/v2/users/me" \
  -H "Authorization: Bearer $ZOOM_ACCESS_TOKEN"

curl -X GET "https://api.zoom.us/v2/users/me/meetings?page_size=30" \
  -H "Authorization: Bearer $ZOOM_ACCESS_TOKEN"
```

The first call validates that the token can access its account context. The second lists meetings for the current user as a quick check that the response has the expected schema. You should get JSON with HTTP 200, or clear JSON error codes with actionable details. An HTML error page is not the expected result.